Zoho Books gives the cash-flow-snapshot skill in Anthropic's small-business plugin no bill object and no cash-flow report. As a result, recurring fixed costs come from the owner or from recurring expenses. The forecast itself is built from invoice due dates and purchase-order expected dates, not from a ledger projection. The skill tells Claude to say so in the sources line, the part of the output that states what the forecast was built from.